**Finding the chunk-and-merge function outside Python**

A developer moving between language versions of Anthropic's legal summarization example for the Claude API will look for the routine that summarizes long documents in chunks and merges the results. C# capitalizes its first letter: `SummarizeLongDocument()`. PHP adds a dollar sign, giving `$summarizeLongDocument()`. Three languages (Java, Go and TypeScript) share the spelling `summarizeLongDocument()`. Python separates the words with underscores, as `summarize_long_document()`.